An office administrator notices that her artifact list now holds two pages with the identical name. She wonders which one tonight's unattended run will refresh, given that nobody will be around to choose.

The publish step of the `morning-plant-pulse` skill, in the Claude for Manufacturing plugin, asks no questions, just like the rest of the run. When two artifacts carry the exact title *"<Site>: Operations Command Center"*, the skill has a fixed rule. It uses the artifact at the stored URL, the one kept on the `## Dashboards` line of the Open work page. Failing that, it uses the most recently updated of the two.

Either way it names both artifacts, so the administrator learns that a duplicate exists and which one received the update.